**Q: Session recordings seem huge. How does Claude find the moment something broke in Fullstory without filling up its context?**

The Fullstory connector's listing on the Claude marketplace describes a two-stage approach it calls "Map a session, then zoom to the moment." Claude first reads a compact timeline of the session. It then jumps to the timestamp where things broke and pulls the details for that point: the screenshot, the DOM (the page's element structure) and a before/after screen diff. The listing says that working this way keeps context light, with the heavier detail retrieved at the moment that matters.